Leila develops a Claude Code plugin that calls connector tools on its own. A user whose organization is under HIPAA reports that one of those calls fails silently, with no request for approval.

The likely cause is the `hipaa-default` mod, a plugin shipped inside Claude Code. It refuses, with no prompt, a plugin's or a settings hook's own call to an MCP or connector tool that an administrator blocked. It likewise refuses such a call to any tool, file or process where a managed deny rule covers the call. The refusal does not apply when the plugin or hook is the organization's. For an organization under HIPAA the mod is seated first of all, unless managed `enabledPlugins` turns it off. Leila asks the user to check whether an administrator blocked that tool or whether a managed deny rule covers the call.